An IT lead wanted a set of managed lab computers to stop sending usage data and crash details from Claude Science, and she searched the admin pages for one switch to flip. Organization settings has no per-member or per-organization telemetry toggle. For the Claude Science desktop app, product-usage telemetry and error reports are turned off per device, in either of two ways.

The first is a line at the top of config.toml, above the first line in square brackets, deployable through MDM:

```toml
disable_telemetry = true
```

Placed below a bracketed line, it's ignored with no message. The second is to set the `DO_NOT_TRACK` environment variable, for example to 1, where the app reads it at launch.

The standalone app has closed: access ended December 16, 2026 (January 8, 2027 for Enterprise), and Claude Science is now in Claude.